**I'm new to this and want C# diagnostics in Claude Code through Anthropic's csharp-lsp plugin. It mentions a language server I have to install. What's the preferred way?**

Install the language server, which is called csharp-ls, as a global .NET tool. The csharp-lsp README marks this method as the recommended one:

```bash
dotnet tool install --global csharp-ls
```

Note that the names differ slightly: the Claude Code plugin is csharp-lsp, while the package you pass to the command is `csharp-ls`. You will need .NET SDK 6.0 or later, which the plugin's README states as a requirement. A Homebrew install is also documented for macOS, but the .NET tool is the route the README recommends.